`content` is the property of a Claude API message object that carries the output in the Anthropic PHP SDK. It is an array of polymorphic blocks, meaning that its elements can be of different kinds. `TextBlock`, `ToolUseBlock` and `ThinkingBlock` are examples, and one response can mix them. Each element exposes `type`, so a short loop shows what came back:

```php
$message = $client->messages->create(
    model: 'claude-opus-5-6',
    maxTokens: 16000,
    messages: [['role' => 'user', 'content' => 'Name three rivers in Europe.']],
);

foreach ($message->content as $block) {
    echo $block->type, "\n";
}
```